Files attached to Discord messages land in `~/.claude/channels/discord/inbox/` only when the assistant asks for them, because the Claude Code Discord plugin does no automatic downloading. Until then, the assistant sees the name, type and size of each attachment in the `<channel>` notification. Older messages located with the `fetch_messages` history tool follow the same path. The request that saves all of a message's attachments and gives back file paths plus metadata is `download_attachment(chat_id, message_id)`.